A laundry-pickup app prints whatever reason arrives with a blocked action straight into the customer chat. Someone rescheduling a collection was greeted with the words "high_risk" and phoned support.

That string is a `reason_code` from Claude Managed Agents. Under the `auto` permission policy the server evaluates each tool call, and for `ask` and `deny` outcomes it adds a code such as `high_risk` or `indeterminate` inside `evaluation.evaluated_permission` on the tool-use event. These codes exist for your client to branch on and to keep in audit records. They are not text to show end users.

The app should store the code and display its own wording, as in this Python sketch:

```python
nested = event.get("evaluation", {}).get("evaluated_permission", {})
audit_record = {"event": event["id"], "reason": nested.get("reason_code")}
if event.get("evaluated_permission") == "deny":
    customer_text = "That step couldn't be completed."
```